**Steps to enable Chat and Cowork unified for one custom role? Enterprise plan.**

Go to Organization settings > Roles, open the role you want to update, and go to "Capabilities." Turn on Chat and Cowork unified for that role, then assign the role to the members who should have the new unified Claude experience. If you want to bring people in gradually, you can sync role membership through SCIM and add members in waves. The organization-level Chat and Cowork unified setting must also be on, and once it is, members with the User, Admin, Owner or Primary Owner role have access as well.